Assumptions about how an unchanged method behaves in the Zoom Meeting SDK's Unreal wrapper should be verified for each wrapper release. The reason is that, for unchanged methods, the wrapper's docs point to the base behavior of the Windows SDK. Both the observation and the advice come from "Unreal Versioning and Compatibility", a reference file under `skills/meeting-sdk/unreal` in the partner-built Zoom plugin for Claude.